**Offboarding a member who used Cowork (local mode)**

Offboarding a member from a Claude Enterprise organization with the HIPAA configuration takes more than removing their account. Cowork (local mode) stores task data on the member's own computer, and removing the member from the organization doesn't delete it. Signing out of Claude Desktop doesn't delete it either. To remove all Cowork data, the administrator can wipe the computer with the organization's device management tool.